**Unset workspace limits, and limits that add up past the org's**

*Two things about Claude Platform workspaces. If I never set a limit on one, is it unlimited? And if my workspace limits sum to more than the organization limit, do I get the sum?*

No on both counts. A workspace with no custom spend or rate limits simply matches the limits of its organization, so it is bounded from the start.

As for the sum, organization-wide limits are always in force, however the workspace figures total. You can end up with workspace limits that together exceed the organization's, but the combined usage of those workspaces is still subject to the organization's limits.